**Can Terraform write the Claude Tag channel block for me?**

*Question: Copying a channel's existing Claude settings into HCL by hand feels error-prone. Is there a shortcut? I assume I'd hand it the Slack ID, C0123456789?*

The shortcut is an import, but it takes the channel's `slch_` ID, which isn't Slack's own ID. For a channel that's already set up in Claude Tag (beta API, Claude Enterprise organizations only), add an `import` block in place of a resource block:

```hcl
import {
  to = anthropic_beta_claude_tag_slack_channel.incidents
  id = "slch_011CZkZmRt4vNq8sHbYw2KdX"
}
```

Next, run `terraform plan -generate-config-out=channel.tf`. Terraform writes a resource block holding the stored settings to `channel.tf`. Review those generated settings and run `terraform apply`. You can delete the `import` block afterward.